To add Zoom meetings to a web project by the recommended route, a developer installs one npm package and then picks the import that matches the chosen view. The embeddable Component View comes in through `import ZoomMtgEmbedded from '@zoom/meetingsdk/embedded'`, while the full-page Client View comes in through `import { ZoomMtg } from '@zoom/meetingsdk'`. Both imports come from the Zoom Meeting SDK for Web, installed with this command:

```bash
npm install @zoom/meetingsdk --save
```